Aiko's analytics company hosts its MCP server at `https://mcp.example.com`. Her sign-in code looks at the server named inside the signed token and, if it is hers, ignores the server named in the request itself. She is preparing for Enterprise Managed Auth on Claude Team and Enterprise plans, where Claude trades an identity assertion (a signed JWT) for an access token so users skip the OAuth consent screen.

The target server can appear in two places: as a `resource` claim in the assertion and as a `resource` parameter on the request. Her authorization server must refuse when either one isn't one of her servers, even when the other one is. Aiko writes two tests: a valid claim with a foreign parameter, and a foreign claim with a valid parameter. Both must be refused.